**My understanding is that `limited` network access on a Claude Managed Agents cloud sandbox still lets me call the Claude API with whatever key I have, even a partner company's. Is that still true?**

You can't count on it anymore. On December 15, 2026, the Claude API started rejecting more calls from Claude Managed Agents cloud sandboxes whose network access is `limited`. A call made with another organization's API key or token was the example given, and it isn't the only kind. The errors reached sandboxes in stages, so a call that still succeeds in one sandbox doesn't show that it will keep working. Anthropic's guide "Claude API restrictions in limited sandboxes" lists the affected calls and explains how to move them.